**I'm looking for the update scope for Zoom Commerce deal registrations and can't find one. What does updating use, and what about reads?**

Updating uses the write scope. According to the granular OAuth scopes reference in the Zoom plugin from Anthropic's knowledge-work-plugins repository, `zoom_commerce:write:deal_registration:admin` is listed both for creating a new deal registration for a partner and for updating an existing one. Reads fall under `zoom_commerce:read:deal_registration:admin`, which is listed for three endpoints: getting the details of a deal registration, getting all valid deal registrations for a partner, and retrieving all valid Zoom Campaigns that a deal registration can be associated with.